Give an agent only the tools its task calls for. In Claude Managed Agents (beta), a coding agent asked to generate Fibonacci numbers and save them to a file uses bash and file operations but makes no use of the web, so web search and web fetch can be disabled for it. All of these prebuilt tools, and more, are enabled through one tool type listed in the agent's `tools`, named `agent_toolset_20260401`.